**Isn't a Managed Agents session limited to a single vault? Our credentials for two MCP servers sit in separate ones.**

There is no need to merge them. The `vault_ids` field of `client.beta.sessions.create` in the TypeScript SDK is an array, so a Claude Managed Agents session can attach one vault or several. A vault contains credentials for the MCP server URLs that the agent declares in `mcp_servers`. With one vault you still pass an array, as in `[vault.id]`. With two:

```typescript
const session = await client.beta.sessions.create({
  agent: agent.id,
  environment_id: environment.id,
  async_tools: { type: "enabled" },
  vault_ids: [inventoryVault.id, ticketsVault.id],
});
```

The agent definition itself holds only each server's type, name and URL, with no auth.